**A log row written before the guidance shows up**

For every second opinion its agent requests, a greenhouse climate controller stores one database row. The code was adapted from a Messages API integration: it scans for `advisor_tool_result` blocks and commits the row when the consultation's thread ends. The rows come out blank.

Two things differ in Claude Managed Agents (beta). First, advice from the advisor, the model that the primary thread consults mid-turn, reaches that thread as an `agent.thread_message_received` event. `advisor_tool_result` blocks belong to the Messages API advisor tool.

Second, the order isn't guaranteed. The advice can arrive after the advisor thread's `session.thread_status_idle` and `session.thread_status_terminated` events, so neither proves delivery. Fill in the row when `agent.thread_message_received` arrives with `from_agent_name` equal to `anthropic.advisor`. Allow for rows that stay empty too, because a failed or interrupted consultation delivers no advice. Advisor models are unavailable on Amazon Bedrock.